# Prompt review: asking Claude Cowork for an ad recap

A campaign owner submitted this draft prompt for Claude Cowork:

```
Look at my ad exports and summarize the numbers. Send the team an update.
```

**Comment 1: no decision is requested.** Summarizing numbers can end in a table. Asking what worked, what didn't, and what the team changes makes the analysis end in a recommendation, with the data behind it.

**Comment 2: the update has no length limit.** A cap such as "top three movers" keeps the Slack post short enough that the team actually reads it.

**Comment 3: nothing here can be refreshed.** Request a shared artifact, meaning an output that stakeholders open from one link and that refreshes from the underlying data. Nobody then has to re-send decks when the data updates.

**Comment 4: check where the exports live.** The Google Ads, Meta, and GA4 exports belong together in the one working folder that Cowork is pointed at. Kept together, they let the analysis join spend to conversion across platforms, and the campaign owner does not have to stitch CSV files by hand.

**Suggested replacement**, the prompt that Claude Academy recommends for an ad performance recap:

```
Analyze this campaign's ad performance and build the recap deck: what worked, what didn't, and what we change next time. Post a digest to the team Slack with the top three movers, and create a shared artifact I can refresh from the underlying data.
```

Its first sentence resolves comment 1, and its second resolves comments 2 and 3. Comment 4 is fixed in the folder rather than in the wording.